A developer inherits a tutoring app built on Claude Managed Agents. In the agent's configuration he finds the identifier `skill_abc123` with no comment beside it, and he wants to look up that one item on the platform.

The identifier belongs to a custom skill, a package of agent instructions managed by the Claude Platform Skills API. The Get Skill operation retrieves a single skill by ID, with the ID placed in the path:

```
GET /v1/skills/{id}
```

For his case the request is:

```
GET /v1/skills/skill_abc123
```

Since he already holds the ID, there is no need to call `GET /v1/skills` and search through the list. If he then wants a particular revision of that skill, the path extends further, to `GET /v1/skills/{id}/versions/{version}`.